While reading connection logs, Priya, a systems administrator, notices that a build host running Claude Code tasks has a second process talking to the outside, and sometimes a WebSocket she didn't expect.

This is normal in a Claude Code self-hosted environment, available in public beta on Team and Enterprise plans and off by default. The runner, the long-lived program that claims sessions, spawns a child Claude Code process for each one. That child has its own traffic: it holds the session's event stream to `api.anthropic.com`, and it makes its own outbound calls for model inference and for git commands run during the session.

The WebSocket appears when a session uses Anthropic-managed git. The child then opens a WebSocket connection to `api.anthropic.com` that carries github.com traffic from `git` and `gh`. Priya should account for the child's connections as well as the runner's polling.